# Troubleshooting: Claude for M365 telemetry never reaches Grafana Cloud

**Symptom.** You set the custom OpenTelemetry collector endpoint of Claude for M365 (the Claude add-ins for Excel, PowerPoint, Word and Outlook) to the OTLP ingest address of a managed service such as Grafana Cloud. No traces arrive, even though the credential is correct.

**Likely cause.** The export starts in a browser, not on a server. In each user's browser, the add-in's taskpane at `https://pivot.claude.ai` posts telemetry straight to your endpoint. Every export is therefore a cross-origin request, and the endpoint has to support CORS (cross-origin resource sharing). Managed OTLP ingest endpoints are built for server-to-server export and generally do not answer a browser's CORS preflight. The browser blocks the export at that point, before any authentication header has been sent, so changing the credential cannot help.

**Fix.**

1. Run an OpenTelemetry Collector of your own.
2. Configure the `cors` block on that collector's OTLP HTTP receiver.
3. Have the collector forward its data to your backend.
4. Point the Claude for M365 collector endpoint at this collector.

Your collector now makes the authenticated call to the backend. No credential needs to appear in the add-in's export headers, which matters because those headers reach the browser of every signed-in user.

**If data is still missing.** Check the address itself against the add-in's address format rules. When the add-in refuses a custom collector's address, it sends no traces and no logs anywhere. The custom collector gets nothing, and nothing goes to Anthropic either.